Everything but the sandbox flows into the monitoring export at a recruiting-events startup, whose badge-bio generator runs on Claude Platform on AWS. The sandbox has now been promoted to a real product, and a developer wants it off the exclusion list. His role holds the permissions for adding and removing workspaces, and he expects that to be enough.

It is not, because this telemetry destination uses an **All except** workspace list. `AddTelemetryDestinationWorkspace` and `RemoveTelemetryDestinationWorkspace` work only on destinations whose **Workspaces** option is **Selected**. An **All except** list is changed with `UpdateAccountTelemetryDestination`, which authorizes `POST /v1/organizations/telemetry_destinations/{id}`.

That IAM action is account-scoped and needs `Resource: "*"`. A destination can export telemetry from every workspace in every region, so the action belongs only with principals trusted with all of that telemetry. Someone who already holds it can make the edit.